Mei copied a teammate's curl command for the direct Claude API and swapped in her company's Microsoft Foundry address. The command still has `Authorization: Bearer $ANTHROPIC_API_KEY` in it, and she holds a Foundry key that she needs to place.

Anthropic's Microsoft Foundry example for the beta Create a Message endpoint of the Messages API sends the key in a header named `api-key`. She replaces the `Authorization` line with that header. The `anthropic-version: 2026-10-21` header stays, and the model is still named in the JSON body as `claude-opus-5-5`.

```bash
curl https://$ANTHROPIC_FOUNDRY_RESOURCE.services.ai.azure.com/anthropic/v1/messages \
    -H 'Content-Type: application/json' \
    -H 'anthropic-version: 2026-10-21' \
    -H "api-key: $ANTHROPIC_FOUNDRY_API_KEY" \
    --max-time 600 \
    -d '{"max_tokens": 1024, "model": "claude-opus-5-5",
         "messages": [{"role": "user", "content": "Hello, world"}]}'
```

The header's value is the key alone, with no `Bearer` word in front of it.